`Anthropic.Mcp` 1.0.0 needs version 13.0.0 of the C# `Anthropic` package, and so does version 1.0.0 of `Anthropic.Bedrock`, `Anthropic.Vertex`, `Anthropic.Foundry`, `Anthropic.Aws` and `Anthropic.GoogleCloud`. A project moving to `Anthropic` 13.0.0, the first C# release on Claude API version `2026-10-21`, takes any of these six that it uses to 1.0.0 in the same upgrade. An earlier version installs next to 13.0.0 anyway, but it can fail when it runs. Amazon Bedrock calls to models numbered 4.6 or lower remain on the current SDK version.